`claude_artifact_moved`, an activity type returned by the Claude Compliance API at `GET /v1/compliance/activities`, records an artifact being moved into, out of or between folders. The mover may be the owner or someone else, and the folder may be shared or not. One exception applies: an artifact that leaves its folder as part of another event, such as its own deletion or the erasure of an account, might not be recorded as a move.